**Copying, scrolling and closing a side answer in Claude Code**

Selecting a side answer with the mouse picks up the terminal's hard-wrapped rendering, not the original text. To get clean, raw Markdown on your clipboard, press `c` instead. A long answer moves with `Up` and `Down`, the earlier exchanges listed above it are cleared with `x`, and any of `Escape`, `Enter` or `Space` closes the answer and puts you back at the prompt. All of these work in Claude Code's `/btw` overlay after the answer has appeared.